The onboarding checklist at a real-estate listing writer built on Claude has a puzzling line: "redo the safeguards groundwork every so often?" A developer added the question mark because nobody knew whether the organization-level work repeats.

It doesn't repeat. The feature is Enterprise Frontier Safeguards (EFS), currently in beta and offered under the company's agreement with Anthropic. For a company that serves Claude to its customers, as this one does with estate agents, setting up the organization for EFS is done once. The job has three parts: the terms, the bucket, and the workspaces. The developer can replace the recurring line with one ticket holding those three items and a link to the "Set up your organization" guide:

https://platform.claude.com/docs/en/manage-claude/enterprise-frontier-safeguards/platforms-set-up

A company that doesn't serve Claude to customers follows "Set up Enterprise Frontier Safeguards on Claude Platform" instead.